**Choosing between a package and manual endpoints for ZFG**

A web app that embeds meetings on Zoom for Government, known as ZFG, can get there through its dependencies or through its configuration. Configuration means setting the ZFG endpoints by hand, including `webEndpoint: 'www.zoomgov.com'` at initialization. The dependency route means installing an npm build made for ZFG, whose version in the example below ends in `-zfg`. Both routes for the Zoom Meeting SDK for Web are documented in the partner-built Zoom plugin's zoom-meeting-sdk-web skill.

```json
{
  "dependencies": {
    "@zoom/meetingsdk": "3.11.2-zfg"
  }
}
```